When one Terraform configuration creates a Claude API workspace and a second manages Managed Agents resources in it, the second could be run with a credential for the wrong workspace. You can have the Anthropic provider halt in that situation by naming the intended workspace in the second configuration's provider block. With an organization-scoped personal key or service account key, the same setting picks the workspace, taking that job over from the credential. The argument for both purposes is `workspace_id`.